**Logging the shell commands that Claude Code spawns**

To log or audit shell activity in Claude Code, you can route spawned commands through a wrapper of your own. The wrapper sees Bash tool calls, hook commands, status line commands, and stdio MCP server startup commands. Such a log has gaps, because PowerShell hooks and exec-form hooks bypass the wrapper. You name the wrapper, for example `/path/to/logger.sh`, in the environment variable `CLAUDE_CODE_SHELL_PREFIX`.